Runners using a training-log app ask for pace averages and trend lines across hundreds of workouts. The developer has Claude write short scripts for the math, then runs them on his own server inside a hand-built container that he would like to stop maintaining.

Claude Platform's code execution tool covers this need. It launched in beta on May 22, 2025, and let Claude run Python code in a secure, sandboxed environment, so the calculation did not have to run on the app's server. Files uploaded through the Files API, launched in beta the same day, could be referenced in the tool.

That first version was Python-only. On September 2, 2025, v2 of the code execution tool launched in beta and replaced it with Bash command execution and direct file manipulation, including writing code in other languages.